# Troubleshooting: services, permissions and usage data on Claude Models on Google Cloud (Anthropic managed)

These entries cover problems that appear between enabling the services and making the first API call to Claude Models on Google Cloud (Anthropic managed).

## The Marketplace service can't be found

**Symptom:** `gcloud services enable` can't find `anthropic-managed-claude.cloudpartnerservices.goog`.

**Fix:** Rerun the command as the account that completed the Google Cloud Marketplace purchase. The alternative is to contact your Anthropic account representative.

## The first API call returns a permission error

Check two things, both on the project that the call targets.

First, confirm that `claude.googleapis.com` is enabled. The following command lists enabled services; replace `my-project-id` with your project ID.

```bash
gcloud services list --enabled --project=my-project-id
```

A fully configured project shows `claude.googleapis.com` and also `anthropic-managed-claude.cloudpartnerservices.goog` in the output.

Second, confirm that the caller has the IAM role `roles/claude.user` or `roles/claude.admin` on that project. The third predefined role, `roles/claude.viewer`, is read-only and doesn't include sending messages.

If both checks pass and the change was recent, wait briefly and try again. A newly granted role or a newly enabled service can take a moment to take effect.

## The Usage page is empty

**Symptom:** You made your first API call, yet the Usage page in the Claude Console shows no data.

**Explanation:** Usage data can take a few minutes to show up in the Claude Console. Reload the page after that interval.